Async tools in Claude Managed Agents let an agent carry on while its tool calls are still running. During that time the agent can do two things: keep working on its task, and respond to the messages you send. A tool call in progress therefore does not have to hold up either the agent's work or its conversation with you.